The `tres-asset-balance-validation` skill in the TRES Finance plugin for Claude Code has three prerequisites. The first is TRES Finance access, authenticated via `get_viewer`. The second is a DeBank API key, and the skill says a free key is available at cloud.debank.com. The third is at least one `0x...` EVM wallet tracked in TRES. As its first step, the skill calls `get_viewer` to confirm the organization name.